**Briefing: Macro and Cross-Market Data from the Alpha Vantage MCP Server**

**What it is.** The Claude marketplace on claude.com carries a listing for the Alpha Vantage MCP Server, and users can add the server to Claude from there. It is a provider of stock market data meant to power quantitative finance workflows, with a remit of stocks, options, fundamentals, earnings, SEC filings, indices, news, exchange rates, commodities and other trading signals. This briefing deals with the parts that describe whole markets and economies.

**Economic indicators.** The server reports measures such as GDP (gross domestic product), CPI (the consumer price index), inflation, unemployment, treasury yields and the federal funds rate.

**Currencies.** Forex and currency exchange rates can be checked through the server.

**Commodities.** Global commodity prices cover gold, silver, oil, natural gas and agricultural goods. Tool names in this area include `ALUMINUM`, `BRENT`, `COFFEE`, `COPPER` and `CORN`, plus one called `ALL_COMMODITIES`.

**Market breadth.** Users can reach 200+ global market indices through the Alpha Vantage MCP Server. Profiles of exchange-traded funds (ETFs) and sector allocations are also available. For a look at which names are moving, it lists the top gainers, the top losers and the most active tickers.

**A possible use.** A market summary could ask Claude for CPI and the federal funds rate, add copper and corn prices and an exchange rate, and finish with several indices and the most active tickers, all drawn from this one server.